Claude Mythos 5.2 and Claude Fable 5.2 do not simply inherit the feature list of Amazon Bedrock as a whole. Bedrock serves both models on `bedrock-runtime` alone, so a platform-level GA or beta status leaves open what these two support. The documentation page for `bedrock-runtime` lists the features that the endpoint lacks, and that list is the one to read. Automatic prompt caching is covered separately: a top-level `cache_control` returns a 400 on that endpoint.